Selecting a content block by its type is how Anthropic's Python batch moderation example locates Claude's answer in a Claude API response. This expression picks the first block whose `type` equals `"text"`:

```python
text_block = next(block for block in response.content if block.type == "text")
```

Next, `json.loads` parses `text_block.text`, and the resulting assessment object goes back to the caller in full, with no fields extracted first. These are the last steps of the function `batch_moderate_messages(messages, unsafe_categories)`.